"Where is the class declaration?" asks a developer at a car-rental company, reading an Anthropic Java SDK sample that opens with a bare `void main()`. The booking software builds on a JDK older than 25.

Anthropic writes its Java samples as JDK 25 compact source files (JEP 512), a format with a plain `void main()` entry point and `IO.println()` for output. An earlier JDK needs two edits: move the body into `public static void main(String[] args)` inside a class, and change each `IO.println(...)` to `System.out.println(...)`.

```java
import com.anthropic.client.AnthropicClient;
import com.anthropic.client.okhttp.AnthropicOkHttpClient;

public class RentalDemo {
    public static void main(String[] args) {
        AnthropicClient client = AnthropicOkHttpClient.fromEnv();
        System.out.println("Client ready");
    }
}
```

Nothing about the Claude API calls changes. The SDK supports Java 8 and later, and those calls read the same on every supported JDK.